**Decision guide: do MCP tunnels on Claude Enterprise fit your organization?**

MCP tunnels link Claude to MCP (Model Context Protocol) servers that sit inside a private network. Four questions, answered from what Anthropic has published about the feature, settle whether and how an organization can adopt them on Claude Enterprise.

**Are the MCP servers you want Claude to use inside your private network?** This is the case that MCP tunnels address. They let Claude connect to those servers, and the organization does not have to open inbound ports on its firewall to allow it.

**Is your organization HIPAA-ready?** If it is, MCP tunnels are not an option, because Anthropic states that tunnels are not available for HIPAA-ready organizations.

**Do you still have tunnels from the research preview?** The research preview was the earlier stage of MCP tunnels, before general availability. Tunnels created then keep working. They do not move over automatically to the generally available MCP tunnels, however, so an organization should not assume that its preview tunnels have already been carried across.

**How do you obtain access?** The route that Anthropic gives is to contact your Anthropic account team. The MCP tunnels docs are the place Anthropic names for getting started.

An Enterprise organization that is not HIPAA-ready and has private MCP servers begins, then, with a message to its Anthropic account team.